# Worked Example: Checking an Initiation Report Against Its Length Targets

Suppose a reviewer opens a report assembled under Task 5 (Report Assembly) of the initiating-coverage skill, from the equity-research plugin in Anthropic's financial-services GitHub repository. The measurements below are hypothetical, while the targets are the ones that the workflow gives Claude.

| Measure | Hypothetical report | Workflow target | Result |
|---|---|---|---|
| Total words | 11,200 | 10,000-15,000 minimum | Meets |
| Pages | 34 | 30-50 minimum | Meets |
| Page density | 50% | 60-80% | Falls short |
| Projection assumptions | 1,400 words | 2,000-3,000 words | Falls short |
| Scenario analysis | 1,650 words | 1,500-2,000 words | Meets |

The overall totals pass, yet two items fail. Page density, meaning how fully each page is occupied, is below the 60-80% range, so 34 pages alone do not satisfy the requirement. The projection assumptions are 600 words under their lower bound. Claude is told to make them detailed, and the workflow labels a thin treatment a pitfall because product-by-product and region-by-region detail is required.

The scenario analysis is within range. It is also meant to be comprehensive, so the reviewer would confirm that it gives specific parameters for the Bull, Base and Bear cases. The total word count carries a condition of its own: every section of the report must be written in full, without placeholders.

These figures support the standard that the workflow states last, which is institutional-quality research "worthy of a $1M+ investment decision." The repository's README adds that its agents do not make investment recommendations and that a qualified professional reviews their work.